**Q: My memo from the claude-for-legal vendor review skill has bracketed labels after every citation. What do they mean, and can I tidy them away?**

They record where each cited statute, regulation or case came from, under the source-attribution rule in Anthropic's vendor-agreement-review skill:

- `[Westlaw]`, `[statute / regulator site]`, or the MCP tool name: retrieved from a legal research connector.
- `[web search — verify]`: found through web search.
- `[model knowledge — verify]`: recalled from training data.
- `[user provided]`: taken from the counterparty draft or house files.

The skill warns that citations tagged `verify` carry higher fabrication risk and should be checked first. As for tidying, its instruction to Claude is "Never strip or collapse the tags."